A finance analyst, Joon, built an expense tracker with Claude in July 2026 and another in September. The September one opens on his phone, while the July one works only on his laptop. The creation date explains the difference. In Claude Cowork, artifacts come in two kinds. Live artifacts are the older kind, created before August 19, 2026, and they work on desktop only. Artifacts created on August 19, 2026 or later work on desktop, on the web, and on mobile. Joon's July tracker is a live artifact, so he should use it in Claude Desktop. The September tracker falls after the cutoff, which is why it is available at claude.ai and in the iOS or Android app as well.